# Which GUID goes where? Questions about Entra claims in Claude API federation

An Azure workload that uses Workload Identity Federation presents a Microsoft Entra token to Anthropic, where a federation rule compares the token's claims with configured values. A v2.0 managed identity token holds four different IDs.

```json
{
  "iss": "https://login.microsoftonline.com/<TENANT_ID>/v2.0",
  "sub": "9f8e7d6c-1a2b-3c4d-5e6f-...",
  "aud": "<APP_ID>",
  "oid": "9f8e7d6c-1a2b-3c4d-5e6f-...",
  "tid": "<TENANT_ID>",
  "azp": "<IDENTITY_CLIENT_ID>",
  "ver": "2.0",
  "exp": 1775527120
}
```

**Why do `sub` and `oid` repeat one value?** Both carry the Object (principal) ID of the managed identity, whether it is system-assigned or user-assigned. Matching `oid` is the default, and it admits that one identity.

**Is `<APP_ID>` my managed identity's app registration?** No. A managed identity exists in Entra only as a service principal and has no app registration. `<APP_ID>` is the client ID of the separate registration that represents the Claude API audience.

**Can the rule skip or loosen the audience check?** It cannot. The rule's `audience` field must always be identical to `aud`.

**When is `azp` the better claim?** It holds the caller's client ID, so it suits the case where every workload sharing one app registration should be authorized. A managed identity's `azp` belongs to that identity alone, which makes it equivalent to `oid`.

**Does `tid` need matching?** Only as defense in depth. The issuer URL already fixes the tenant.

**My decoded token looks different. Why?** Check `ver`. A value of `1.0`, which a reused registration that emits v1.0 tokens produces, means that claim names and values differ from those above. Decode a real token's payload before writing the rule.